Waiting on an email alone is unreliable if you applied for Enterprise Frontier Safeguards (beta) from Claude Platform on AWS or from Claude Models on Google Cloud (Anthropic managed), since Anthropic's decision message might never arrive. Look in the Verification Portal too. On those platforms the Console is the only way in, both for checking and for applying: its Grants or Programs page has the **Open Verification Portal** button. Applying continues with **Apply** on the **Enterprise Frontier Safeguards** card and then **Start application**.